**Which mode do sessions start in for organizations on the Claude Code + Cowork HIPAA configuration, and can that default be disabled?**

As of Claude Code 2.1.326, terminal and VS Code sessions in organizations with the Claude Code + Cowork HIPAA configuration start in auto mode by default. The `disableAutoMode` setting turns that off.

A second change in 2.1.326 concerns how auto mode's actions are checked for those organizations. On a direct Anthropic API connection, the server-side classifier now checks actions, as it does for other organizations. The changelog states this for direct Anthropic API connections and does not mention other kinds of connection.